The Code with Claude session "Ship your first Managed Agent" builds its incident-investigator agent in six functions. Between them, those functions define three things on Anthropic's Managed Agents platform, namely an Agent, an Environment and a Session. They also handle streaming events and wiring up custom tools for the agent.